A field-notes app for hikers streams Claude's trail summaries over patchy mobile signal. The connection drops halfway through the very first response of a turn, and the developer searches the partial data for something to resume with. Nothing is there.

The app has enabled Resumable Messages, the Claude Platform beta with the header `resumption-2026-10-08`, but it can't cover this case. The resumption token comes only at the end of a response. A first request whose connection drops never reaches that point, so the app has no token for the turn. The developer should handle it with the error recovery approach for streaming messages instead.

The situation differs for a later, resuming request. That request already carries a token, so if its response never arrives it can be sent again with the same one.